`--words-per-line <n>` is an override flag of `quickdesign video subtitle`, the QuickDesign CLI command that burns captions into a video. It sets how many words each caption line holds. A value of 1 gives single-word captions in the TikTok style, 3 gives a phrase, and a value from 8 to 12 gives a full sentence. It replaces the words-per-line setting of whichever style preset is in use.

```bash
quickdesign video subtitle ./final.mp4 --words-per-line 3 -o ./final-subbed.mp4 --wait
```